A key handed to an agent as plain text does not vanish after the turn that needed it. In Claude Managed Agents it remains stored and readable via the API until the session's life ends, whether it was put in the system prompt or in a user message, and compaction summaries include it too. Keep API keys out of both places. The store that retains them is the session's event history, which `events.list()` returns.